**`WorkloadIdentityCredentials` (Anthropic Python SDK, AKS)**

`WorkloadIdentityCredentials` authenticates an Anthropic Python SDK client through Workload Identity Federation. On Azure Kubernetes Service (AKS), its `identity_token_provider` is a function returning the Microsoft Entra access token as a string. Pass it as `credentials`, then call the Claude API normally. `<APP_ID>` is the audience app registration's client ID.

```python
import os
from pathlib import Path

import anthropic
import requests
from anthropic import WorkloadIdentityCredentials


def fetch_entra_token_via_federation() -> str:
    federated_token = Path(os.environ["AZURE_FEDERATED_TOKEN_FILE"]).read_text()
    response = requests.post(
        f"https://login.microsoftonline.com/{os.environ['AZURE_TENANT_ID']}/oauth2/v2.0/token",
        data={
            "client_id": os.environ["AZURE_CLIENT_ID"],
            "grant_type": "client_credentials",
            "scope": "api://<APP_ID>/.default",
            "client_assertion_type": "urn:ietf:params:oauth:client-assertion-type:jwt-bearer",
            "client_assertion": federated_token,
        },
        timeout=5,
    )
    response.raise_for_status()
    return response.json()["access_token"]


client = anthropic.Anthropic(
    credentials=WorkloadIdentityCredentials(
        identity_token_provider=fetch_entra_token_via_federation,
        federation_rule_id=os.environ["ANTHROPIC_FEDERATION_RULE_ID"],
        organization_id=os.environ["ANTHROPIC_ORGANIZATION_ID"],
        service_account_id=os.environ["ANTHROPIC_SERVICE_ACCOUNT_ID"],
        workspace_id=os.environ.get("ANTHROPIC_WORKSPACE_ID"),
    ),
)

message = client.messages.create(
    model="claude-opus-5-6",
    max_tokens=1024,
    messages=[{"role": "user", "content": "Hello from Azure"}],
)
```